Riders ask a city bus assistant when the next number 14 arrives, and Claude requests a timetable lookup through a tool that the developer defined. To make logs readable, the backend swaps Claude's lookup request for the note "(checked the timetable)" and sends that rewritten turn back in the next call.

That rewrite breaks a rule of the Claude Messages API. When a response returns to the API as an `assistant` message, its `content` should be exactly what the API produced. A response's `content` is an array of blocks, and besides text it can include `thinking` blocks and `tool_use` blocks. During tool use, those blocks must go back as they came.

The developer separates the two jobs. The original `content` array is stored untouched and appended to `messages` with the `assistant` role. The friendly note is generated separately for the log and never enters a request.